`cannot_sign_out_owner` is an HTTP 403 error in the Claude platform's beta organization Users API. It means the member targeted by Sign Out User is an owner or has owner permissions, and this API key or token cannot sign them out. In a Claude Enterprise organization, an API key with the `write:members` scope can.

```
error_code: "cannot_sign_out_owner"
```